Before planning file transfer for self-hosted Claude Managed Agents, identify what runs your sandboxes: Kubernetes or Docker Compose, a worker that you launch, or a container that you launch per session. The answer determines the method for moving files in and out, because there is no API that serves the place where the agent keeps them. That place is the sandbox's working directory, which is `/workspace` in the Kubernetes and Docker Compose case.